`isMissing()` and `isNull()` are two checks on `JsonField`, a class in the Anthropic Java SDK's `com.anthropic.core` package that carries a response property's raw JSON value. The first reports that the JSON response doesn't contain the property at all. The second reports that the property is there with the literal value null. A `JsonField` comes from the property's method with a `_` prefix, such as `_id()` on the result of a Messages call.

```java
import com.anthropic.core.JsonField;

JsonField<String> id = client.messages().create(params)._id();
boolean absent = id.isMissing();
boolean literalNull = id.isNull();
```